**When separate tool lists are not enough separation**

Giving two agents different tools does not give them different files or secrets. If both run inside one multiagent session on Claude Managed Agents (beta), they work in the same sandbox and share the credentials from the vault. For a support workflow in which one agent reads untrusted text and another acts on orders, a firmer boundary comes from a separate environment and a separate vault on each side. Your application then hands over a fixed value such as the order ID. The design that provides this boundary is two sessions in place of one.